Ines administers Claude Code on Bedrock for a data team. One analyst holds a Bedrock API key and doesn't know where to put it, while others keep stopping work to renew their AWS tokens by hand.

For the key, Claude Code version 1.0.51 (July 11, 2025) added Bedrock API key support through the `AWS_BEARER_TOKEN_BEDROCK` environment variable; the analyst sets the key there.

For renewal, version 1.0.53 (July 18, 2025) added two helper script settings for AWS token refresh:

- `awsAuthRefresh` is for foreground operations, such as `aws sso login`.
- `awsCredentialExport` is for background operation with an STS-like response.

Analysts who sign in with `aws sso login` belong with `awsAuthRefresh`. A script that runs in the background and returns an STS-like response belongs in `awsCredentialExport`.